Nadia is creating a new application entry in her agency's identity provider for Claude for Government. The provider's form asks for a return address and something called an "Identifier", and she isn't sure what to type.

Both values are on the single sign-on card of the Identity and access page, ready to copy:

- **Redirect URI / ACS URL** is where the provider sends the user back after authentication. OIDC calls it the Redirect URI and SAML calls it the Assertion Consumer Service URL, but the value is identical for both protocols.
- **SP Entity ID / Audience** is the unique identifier the provider uses to recognize this application. Depending on the provider, the field may be labeled Identifier, Entity ID or Audience URI.

Nadia's "Identifier" box takes the **SP Entity ID / Audience** value.